**Q: When did the C# SDK get MCP tool-list pinning, and was that the same release that typed the computer and browser tool calls?**

Those were two different releases of the Anthropic C# SDK. Version 12.50.0 (2026-09-22) added inline tool definitions and MCP tool-list pinning (beta), where MCP is the Model Context Protocol. That release also added support for `claude-opus-5-5`.

Typed tool calls for the computer and browser toolsets came about two weeks later, in version 12.54.0 (2026-10-07), together with `claude-haiku-5-5`.

For planning an upgrade, 12.50.0 is enough for inline tool definitions and MCP tool-list pinning, keeping the beta label in mind. Typed computer and browser toolset tool calls need 12.54.0, which is the first version that includes all of these additions.